**Why does rerunning MCP tunnel setup leave the same CA? (Claude Enterprise)**

*We supplied no certificate, so setup generated our tunnel's CA. I thought running setup again would mint a new one, but would it?*

Not by itself: the setup component keeps any stored certificate authority (CA) when it reruns. To replace a setup-created CA, work in the cluster or on the first host, and begin with these steps:

1. Print the CA fingerprint and record it.
2. Ask an Owner to create a setup token for the tunnel under **Setup tokens**.
3. Delete the stored CA.
4. Run setup immediately.

Serving, testing and revocation steps follow. Before step 3, confirm that the tunnel, which allows two CAs, has room for a new one. Don't delete the stored CA until it does.